An engineering manager at a bike-sharing startup needs a working starting point for attaching a Bundle to one Slack channel as code. The Anthropic Terraform provider's documentation gives this example for the `anthropic_beta_claude_tag_bundle_target` resource:

```terraform
resource "anthropic_beta_claude_tag_bundle_target" "example_beta_claude_tag_bundle_target" {
  bundle_id        = "capp_011CZkZjLP1cWxj5EtMmdgbq"
  slack_channel_id = "slch_01SvpyRQK3nN6eH9uhRA7n1q"
  type             = "slack_channel"
}
```

Three arguments do the work. `bundle_id` names the Bundle with an identifier beginning `capp_`, and `slack_channel_id` names the channel with one beginning `slch_`. The line `type = "slack_channel"` states that the target is a channel rather than a workspace. She swaps in her own Bundle and channel identifiers and keeps `type` as shown. The provider is in public beta, so breaking changes may later require updates to the configuration.